**Q: I flipped through three models with /model in Claude Code before typing anything. Will Claude get my PostModelSwitch guidance for all three, stacked up?**

No, only one of them reaches Claude. `PostModelSwitch` hooks, supported from Claude Code v2.1.251, run after the session's model changes, and their output is delivered with the next request. When several changes happen before that request goes out, Claude Code passes along just the output tied to the target model of the final switch. Suppose you go from Sonnet to Opus with `/model opus` and then switch back to a Sonnet model before sending a prompt. The text your hook produced for the Opus switch isn't delivered, and Claude sees only the output for the Sonnet model you ended on.